`session.thread_status_idle`, `session.usage` and `session.status_idle` are the three event types that announce a budget pause on a Claude Managed Agents event stream, and they arrive in that order:

1. `session.thread_status_idle` carries `stop_reason: budget_reached` and is emitted for each thread as it pauses.
2. `session.usage` reports cumulative usage and tracked list cost.
3. `session.status_idle` carries `stop_reason: budget_reached` for the session as a whole.

A budget pause happens when consumed list cost reaches the cap set on the session.